Training data ending in January 2026 means that a model may be unaware of what happened in February 2026 or later, and may give inaccurate information when asked about it. Among the Claude models with this knowledge cutoff are Claude Fable 5 and Claude Sonnet 5. The same January 2026 date also applies to Claude Opus 4.8 and Claude Opus 4.7.